Checking how large an audience is before a send goes out is possible from Claude or another AI assistant when an Attentive account is connected. The same feature area covers creating and updating audience segments, which draw on the account's subscriber attributes and product attributes. These are the segment features of the Attentive MCP server, the plugin listed as Attentive in the Claude marketplace.